A freelance DevOps consultant wants one set of instructions that works across several client repositories, with the repository name and pull request number filled in on each run.

The `prompt` input of Claude Code Action accepts any GitHub context variable in standard GitHub Actions syntax. Examples include:

- `${{ github.repository }}`, the repository name
- `${{ github.event.pull_request.number }}`, the PR number
- `${{ github.event.issue.number }}`, the issue number
- `${{ github.event.pull_request.title }}`, the PR title
- `${{ github.event.pull_request.body }}`, the PR description
- `${{ github.event.comment.body }}`, the comment text
- `${{ github.actor }}`, the user who triggered the workflow
- `${{ github.base_ref }}`, the PR base branch
- `${{ github.head_ref }}`, the PR head branch

The action's documentation warns that titles, descriptions, comments and branch names can come from people without write access, and it advises passing only numbers, especially in a public repository.